Filtering a Claude Platform report to particular projects requires their IDs, and an earlier report can supply them. Group a Usage and Cost Analytics API request (beta header `analytics-usage-cost-2026-08-24`) with `group_by[]=claude_project_id`, which returns a row for each project, then pass the IDs you want as `claude_project_ids[]=claude_proj_...`. A project that has been upgraded needs every one of its IDs listed as its own entry. The field to read from each row is `claude_project_id`, which appears as `ClaudeProjectID` in C# and Go, `claudeProjectID` in PHP and `claudeProjectId` in Java.